Strict tool use on the Claude API holds Claude's tool inputs to the tool's JSON Schema, and a booking system shows the effect. The system needs `passengers: int`. With `strict: true` on the tool definition, the response contains `passengers: 2`. Without strict mode, Claude might instead supply `passengers: "two"` or `passengers: "2"`, both of which are strings and not integers.